**Q: So I manage a small group at a life sciences company, and someone forwarded me the Cortellis Regulatory Intelligence page for Claude. Before I spend time on it, who is it actually meant for, and what is it supposed to do for them?**

Your group falls within the stated audience. Insira's Cortellis Regulatory Intelligence connector, listed in the Claude marketplace on claude.com, is designed for life sciences and regulatory teams. The listing says the connector delivers "fast, transparent, and compliant insights", and it names three ways these help users: accelerating research, reducing manual effort, and making better-informed decisions. Those benefits are the listing's claims about the product. The connector works by linking Claude to Insira's global regulatory content.